**The `pincode_updated` event**

`pincode_updated` is the Zoom Cobrowse SDK event through which a customer page receives the session PIN. The page subscribes with `session.on`, and the handler's `payload.pincode` is the authoritative PIN for agent join, which the customer shares with the support agent. The Cobrowse get-started guide in the partner-built Zoom plugin for Claude warns against showing or relying on provisional PIN values from backend or session placeholders.

```javascript
session.on("pincode_updated", (payload) => {
  console.log("PIN Code:", payload.pincode);
});
```